`session.deleted` is the last event that a Claude Managed Agents (beta) session emits. It is produced when the session is deleted, and it ends any active event stream. Sessions are stateful resources, and their transcripts persist until you delete them. Managed Agents is not eligible for zero data retention (ZDR), with one exception: self-hosted Managed Agents under Legacy ZDR.